**Troubleshooting: a Create Agent request is not accepted**

This entry covers `POST /v1/agents` in Claude Managed Agents, a beta endpoint that requires the `anthropic-beta` value `managed-agents-2026-04-01`. When a request body fails, four areas are worth checking.

**The IAM role ARN.** With an `execution_identity` of type `aws_role`, test `role_arn` against `^arn:aws(-[a-z]+)*:iam::[0-9]{12}:role/[\w+=,.@/-]+$`. An account ID with 11 or 13 digits does not match, and neither does an ARN without the `:role/` segment. The value is also capped at 2048 characters. `arn:aws:iam::123456789012:role/my-agent-runner` is a valid form.

**Unused MCP servers.** Compare the `mcp_servers` array with the `tools` array. Each MCP server needs an `mcp_toolset` in `tools` that references it, and unreferenced servers are rejected. Either add the toolset or delete the server. Look also for repeated names or more than 20 servers.

**The coordinator roster.** When `multiagent` has `type: "coordinator"`, its `agents` roster lists the agents that may be spawned as session threads. Entries must point to distinct agents after `self` and plain ID strings are resolved, so listing one agent both as a string and as a `{"type": "agent"}` object counts as a duplicate. Only one `self` entry is allowed. Every referenced agent has to exist and must not be archived. It also must not have `multiagent` set itself, because the depth limit is 1.

**No agents left to run.** When `multiagent` has `type: "multiagent_20261001"`, `subagents` and `workflows` each have an `inline_agents` setting, which governs unsaved agents defined on the spot and is enabled by default. If you disable it for either member, that member's own `predefined_agents` list must name at least one saved agent.